# Peaks Versus Genes: How scATAC-seq Data Reads in a Scanpy and PeakVI Workflow

In single-cell ATAC-seq (scATAC-seq), the variables of the data matrix are peaks, yet some scanpy names refer to genes. The PeakVI reference in the scvi-tools skill of Anthropic's Bio-Research plugin shows where the difference matters.

**Input.** The matrix pairs peaks with cells. From 10x Genomics Cell Ranger ATAC it usually arrives in filtered_peak_bc_matrix format and is read with `sc.read_10x_h5("filtered_peak_bc_matrix.h5")` or `sc.read_10x_mtx("filtered_peak_bc_matrix/")`. Projects in ArchR or Signac need an export from R first, such as ArchR's `saveArchRProject` or Signac's peak matrix and metadata, before Python can read them.

**Metric names.** After `sc.pp.calculate_qc_metrics(adata, inplace=True)`, two columns carry ATAC-specific meanings, and the reference copies each into a new column:

| Scanpy column | Meaning for ATAC data | Copied to |
|---|---|---|
| `n_genes_by_counts` | peaks per cell | `n_peaks` |
| `total_counts` | fragments per cell | `total_fragments` |

**Feature selection.** The reference states that, unlike in RNA-seq, selection of peaks is less established. Its three alternatives are the top 50,000 most accessible peaks, high-variance peaks chosen with scikit-learn's `VarianceThreshold(threshold=0.05)` (most informative for clustering), and peaks in promoters or gene bodies, an option that depends on peak annotation.

**Feature names.** In the reference's example format, a peak is named by its coordinates, as in `chr1:1000-2000`. Linking it to its nearest gene with pybedtools or a similar tool starts by splitting the name on ':' and '-' into BED format, which yields a pandas DataFrame holding `chrom`, `start`, `end` and `peak`.